**Our team reviews code in an internal tool. Are Claude Code's pull request links hardwired to github.com?**

They aren't. The `prUrlTemplate` setting in Claude Code points PR links at an internal code-review tool instead of github.com. It is one of the Git and attribution settings.

The key is accepted in any settings file, so you can choose where it lives. Put it in `~/.claude/settings.json` for your user settings, in `.claude/settings.json` for the project, or in `.claude/settings.local.json` for local settings. If your organization deploys managed settings, an administrator can set `prUrlTemplate` there as well.